**`default_config` versus `add_config`: what's the difference?**

*Both show up on the Managed Agents toolset type in the Rust crate and I can't tell which one I want.*

They work at different scopes. The agent toolset starts as `BetaManagedAgentsAgentToolset20260401Params::new()`. Its `.default_config(...)` method sets the default configuration, and `.add_config(...)` supplies the configuration for a single tool. Call `.add_config(...)` once per tool that needs its own settings. This toolset defaults to the `auto` permission policy, under which a call can pause for your approval, and disables web search:

```rust
let toolset = BetaManagedAgentsAgentToolset20260401Params::new()
    .default_config(
        BetaManagedAgentsAgentToolsetDefaultConfigParams::new()
            .permission_policy(BetaManagedAgentsPermissionPolicy::auto()),
    )
    .add_config(BetaManagedAgentsWebSearchToolConfigParams::new().enabled(false));
```

Attach it by chaining `.add_tool(toolset)` after `.build()` on `AgentCreateParams`. These beta types are in `anthropic::types::beta::agents`.